After a long conversation, a policy researcher has a finished Claude Doc that summarizes her findings on transit funding. Her director now wants the same material as a presentation. She dreads opening a fresh chat and explaining the project, the audience and the conclusions all over again.

She doesn't have to repeat any of it. The doc is a Claude artifact, work that Claude builds and keeps open beside the conversation, and once one artifact exists, the next can be built from it without explaining the work again. She writes, "Turn this Claude Doc into a six-slide deck," and Claude builds the deck from the doc. Claude Docs and Claude Slides are both available on every plan, including Free.